Deleting a chat in Claude Desktop on third-party (3P) also removes the live artifacts, designs, and slide decks made in that chat. This matters when an export is too large, because one fix is to clear out unneeded sessions from the last 30 days and export once more. Anything worth keeping should be saved as a copy on the old device beforehand. Deletion is the route to take when the export is past the 20 GB or 5,000,000-file import limit and the dialog shows no **Shorten date range** option.